Piano teachers upload sheet music to a practice-planning app, some as PDFs and some as photos. The app refers to uploaded scores with a `file` source and to public scores with a `url` source, and Claude's Messages API handles both. When the developer adds a step that measures each request first, every request with a score fails with `invalid_request_error`.

The token counting endpoint, `messages/count_tokens`, does support images and PDFs, but only as base64. An `image` or `document` block whose source is `url` or `file` is refused there, even though the Messages API accepts it.

The fix is to read the score's bytes, encode them as base64 and embed them in the request being counted. For a photo in Python, the block looks like this, with `image_data` holding the encoded string:

```python
{
    "type": "image",
    "source": {
        "type": "base64",
        "media_type": "image/jpeg",
        "data": image_data,
    },
}
```